**`effortLevel` and `modelSettings` in Claude Code background sessions**

The saved effort in Claude Code's `settings.json` is either the `effortLevel` key or a `modelSettings` entry. When a background session took its effort from one of these, and not from the `--effort` flag or the `/effort` command, Claude Code reads the settings again every time it starts a process for that session. Editing the saved effort therefore affects sessions you send to the background with `←` or `/bg`, and it affects their later restarts as well.